Field mappings, consent provenance, suppression records, duplicates and safe defaults all get validated by one of the skills in the Claude marketplace plugin Mailchimp Skills – Automations.app. These checks are part of preparing a Mailchimp contact import or cleanup, and the input is a sanitized CSV file. In the plugin's listing, the skill goes by `mailchimp-contact-import-qa`.